`enabled` is the per-tool switch in the `configs` array of `agent_toolset_20260401`, the agent toolset of Claude Managed Agents (beta `managed-agents-2026-04-01`). For `web_fetch` and `web_search`, it should be true only when the job, as described, needs the web. An agent built for general-purpose or open-ended work keeps both switches false:

```json
"configs": [
  { "name": "web_fetch", "enabled": false },
  { "name": "web_search", "enabled": false }
]
```